A change early in a Claude Code request forces the API to recompute all the content that follows it, even the parts that are identical to before. Individual files or segments are never cached separately. This behavior comes from prefix matching, in which the beginning of the request, the prefix, must match recently processed content exactly. In an ordinary turn the whole previous request serves as that prefix, so just the newest exchange needs full processing.